# Bug report: nightly script retries the Claude Messages API forever

**Setup.** A scheduled script posts to the Claude Messages API over plain HTTP, with no SDK. On a 429 it sleeps one second and tries again, without a limit.

**Observed.** The loop ran until morning, and every response was a 429 `rate_limit_error`.

**Cause.** The organization had reached its monthly spend cap. That kind of 429 keeps failing until access resumes, so retrying could not clear it. The response said so in `error.details.error_code`, whose value was `enforced_spend_limit_reached`, but the script discarded the body.

**Required fixes.**

1. Parse the body. Claude API errors are JSON with a top-level `error` object that always holds `type` and `message`. Log the `request_id` field as well, for tracking and debugging.
2. Tolerate change. Under the API versioning policy, values in these objects can expand and new `type` values can appear.
3. Stop at once when the error code is `enforced_spend_limit_reached`.
4. Cap retries for every 429, with or without a code. Other APIs that return this 429, Claude Managed Agents among them, do not add the code. Only `message` differs there, and code should not match on it.
5. Replace the fixed sleep. Callers without an SDK must follow `x-should-retry` and `retry-after` themselves, and use backoff with a retry limit.

**Reference behavior.** The Claude SDKs wait as long as `retry-after` says. When that header is missing, they use exponential backoff from 0.5 to 8 seconds, which is the range the script will copy.